Parallel workflows, as Anthropic's "Building Effective AI Agents" guide explains them, have all agents work at the same time instead of one after another. The guide attributes two benefits to this arrangement: overall runtime is reduced, and the problem space gets comprehensive coverage. It adds that each agent can independently produce results within the workload, for example by invoking tools or by updating different data stores.